**I run a small night crew, and some of my people start at 10 PM and finish at 6 the next morning. I figure the payroll-prep skill in Anthropic's Small Business plugin puts that whole shift on the day they clocked in. Have I got that right?**

Yes, that is the default. When it normalizes timesheets into one row per person per day, the payroll-prep skill tells Claude that a shift crossing midnight belongs to the day it started. A shift running from 10 PM Monday to 6 AM Tuesday is recorded under Monday. The rule has one exception: your own policy as the business owner. If your policy assigns overnight shifts differently, the skill follows that policy instead of the start-day rule.